`bash_code_execution_result` reports the outcome of a Bash command that Claude ran with the code execution tool, in versions `code_execution_20250825` or later. It appears as the `content` of a `bash_code_execution_tool_result` block:

```json
{"type": "bash_code_execution_result", "stdout": "   A  B  C\n0  1  2  3\n1  4  5  6", "stderr": "", "return_code": 0, "content": []}
```

File operations in those same versions have a separate family of response types, which follow the pattern `text_editor_code_execution_*_result`.